**How to choose a minimum Anthropic PHP SDK version from a model and a feature list**

1. Find the release of the Anthropic PHP SDK that added the model.

| Model ID | Added in | Date |
|---|---|---|
| `claude-opus-4-7` | 0.16.0 | 2026-04-16 |
| `claude-opus-4-8` | 0.25.0 | 2026-05-28 |
| `claude-mythos-5`, `claude-fable-5` | 0.28.0 | 2026-06-09 |
| `claude-sonnet-5` | 0.33.0 | 2026-06-30 |
| `claude-opus-5` | 0.40.0 | 2026-07-24 |

2. Check for deprecation. Version 0.26.0 (2026-06-05) marked Claude Opus 4.1 as deprecated.

3. Look up the release behind each feature that the application uses. Token budgets and `user_profiles` arrived in 0.16.0. The cache diagnostics beta followed in 0.22.0 (2026-05-13), and cache diagnostics became generally available in 0.52.0 (2026-09-28). Version 0.24.0 (2026-05-21) added the `thinking-token-count` beta, which supplies estimated tokens in thinking block deltas during streaming. Mid-conversation system blocks and `usage.output_tokens_details` shipped in 0.25.0. The `code_execution_20260120` tool came in 0.30.0 (2026-06-18), `system.message` streaming events in 0.31.0 (2026-06-24), and the 20260318 web fetch tool in 0.32.0 (2026-06-29).

4. Take the highest version from steps 1 and 3.

Consider an application that calls `claude-opus-4-8`, reads `usage.output_tokens_details` and uses the 20260318 web fetch tool. The model and the usage field both date from 0.25.0, but the web fetch tool dates from 0.32.0, so 0.32.0 is the earliest release that includes all three. Moving the same application to `claude-sonnet-5` raises the answer to 0.33.0, and moving it to `claude-opus-5` raises it to 0.40.0.